Recovery from a suspected MCP tunnel breach on Claude Platform (research preview) continues with three steps once the old tunnel is archived. The operator reports the suspected compromise to Anthropic support. Next comes provisioning a fresh tunnel and rotating any OAuth tokens that the affected MCP servers issued. Finally, the operator inspects the logs of the proxy, cloudflared and the MCP servers for the window of suspected compromise, and the new tunnel is brought online only when that inspection has been done.